**Approved MCP servers and deferred tool schemas in Claude Code**

At the beginning of an interactive Claude Code session, a project's Model Context Protocol (MCP) servers are loaded provided that you have approved them. The schemas of the tools on those servers are not all loaded at that moment by default. Tool search brings them in on demand instead. The project-scoped servers subject to this behavior are the ones configured in `.mcp.json`.